A `.client.ts` plugin or the `<ClientOnly>` component is how a Nuxt 3 app keeps the Zoom Video SDK client-side, according to the Zoom plugin's framework-integrations guide. The same guide says that a Vue SPA (single-page app) needs no special handling. Its Nuxt 3 example uses the plugin approach:

```typescript
// plugins/videosdk.client.ts
import ZoomVideo from '@zoom/videosdk';

export default defineNuxtPlugin(() => {
  return {
    provide: {
      zoomVideo: ZoomVideo,
    },
  };
});
```